**From a numeric weight to a Claude token name**

Four numeric font weights, 400, 500, 600, and 700, are available to MCP Apps through the style variables (CSS custom properties) sent by Claude's host client. MCP Apps are interactive interfaces that appear in the conversation. A developer who wants 700 references `font-weight-bold`, 600 maps to `font-weight-semibold`, 500 to `font-weight-medium`, and 400 to `font-weight-normal`.

```css
.my-app {
  font-weight: var(--font-weight-normal);
}
```